"Schedule a weekly standup every Monday for four weeks" is a typical request in a team-calendar app. The developer has started writing a function that guesses from the wording how many calendar calls the request will need, so that the code can run that many rounds.

No such estimate is needed with tool use on the Claude API. An agentic loop, the loop that runs requested tools and returns their results, might execute once or several times depending on how Claude breaks the task down. The loop takes its signal from each response's `stop_reason` field and keeps no planned count.

With the Anthropic Python SDK, the condition is:

```python
while response.stop_reason == "tool_use":
```

Inside it, the code runs the requested tool, appends the result to `messages`, and calls `client.messages.create` again. The same code handles one round or several, so the guessing function can be deleted.